Every policy draft from `/policy-drafting` and every offer-letter check from `/hiring-review` in Anthropic's employment-legal plugin gets compared with what the company's handbook already commits to. That comparison rests on a reading done at setup, when Claude goes through the current handbook for promises made to employees, any state supplements, missing topics it ought to address, and policies that vary by jurisdiction, such as paid time off (PTO) accrual, final pay and leave. The reading is part of the `cold-start-interview` skill in the claude-for-legal repository.